Gareth installed a plugin that bundles a connection to his error tracker, yet Claude Code keeps using the one he added himself months ago. The two have different names, so he expected both to connect.

Names aren't the only test. These connections are MCP servers, and Claude Code detects duplicates among them in two ways:

- **Across local, project, and user scope**, it matches by name.
- **For plugin-provided servers and claude.ai connectors**, it matches by endpoint. One that points at the same URL or command as an enabled, higher-precedence server counts as a duplicate.

Gareth's own entry is at user scope, which ranks above plugin-provided servers. It is enabled and has the same URL as the plugin's server, so Claude Code treats them as one server and connects once with his definition, whatever the plugin calls its copy.